Luis owns two bakeries and has a year of sales figures. He has loose questions: which weekdays are slow, whether the second shop sells more pastries than bread, and how December compared with July. Scrolling through rows of numbers hasn't answered any of them.

For quick, exploratory questions like these, the kind of Claude artifact to use is Claude Data. Claude has named kinds of artifacts for common work, and Claude Data is best for a dashboard of charts and numbers built from a person's own data. It is for paid plans.

On a paid plan, Luis can say in a conversation, "Use Claude Data to build a dashboard of my sales by shop and weekday." If he leaves out the name and just describes the dashboard he wants, Claude picks the kind of artifact that fits the task.